**Which breakout should you pick in the Agent SDK Workshop?**

A breakout is an exercise in Part 2 of the Agent SDK Workshop (anthropics/agent-sdk-workshop), in which you assemble an agent for one use case with the Claude Agent SDK for Python. The parts come from a ready-made library of 19 tools, grouped into 6 categories, and 6 sub-agents. You make your choices in the breakout's own `config.py`, where you select the tools and sub-agents to enable and write the system prompt.

There are six breakouts. Match your interest to one of them:

- **You want a familiar task.** Choose `00-warmup`, which repeats the briefing task from the guided demo but assembles it the breakout way.
- **You support executives.** Choose `chief-of-staff`, which covers board meeting prep, email drafting and exec briefings.
- **You handle tickets.** Choose `customer-support`, which is about ticket triage with KB-grounded responses.
- **You investigate incidents.** Choose `sre-agent`, in which the agent correlates deploys, metrics and runbooks.
- **You manage renewals.** Choose `account-intelligence`, a pre-renewal account review that surfaces hidden churn risks.
- **You brought your own use case.** Choose `freeform`, a blank canvas.

To see the options from the terminal, run the `breakout` command with no argument. To run one, add its name:

```bash
./workshop breakout
./workshop breakout sre-agent
```

On Windows, put `python` in front of the command, as in `python workshop breakout`.